**Q: How far along was the tooling for MCP interceptors when the group got chartered? I'd especially like a sidecar I can deploy and a command-line tool for testing.**

The two pieces you want were the least advanced. In the MCP Interceptors Working Group charter dated 2026-04-21, the common interceptor sidecar runtime and the CLI client for interceptor invocation and testing were both marked Ideating. Three other items were In Progress: the reference implementation in the Go SDK, the reference implementation in the C# SDK, and the sample interceptors, which cover PII redaction, schema validation, and audit logging. None of these work items had a target date, and each champion was listed as TBD. Interceptors are a proposed Model Context Protocol (MCP) primitive for validating or transforming context operations.